**Versioned tool identifiers in the Anthropic Go SDK**

`text_editor_20250429` was added to the Anthropic Go SDK (`anthropic-sdk-go`) in version 1.3.0 (2025-06-03), and `text_editor_20250728` came in version 1.7.0 (2025-08-05). The SDK added the `code-execution-2025-08-26` tool in version 1.10.0 (2025-09-02) and the `web_fetch_20250910` tool in version 1.12.0 (2025-09-10). The code execution identifier uses hyphens, while the other three use underscores.